Years of patches have piled up in the prompt behind a property-listing writer, most of them added for an older Claude model. During a migration on the Claude API, the developer runs the app's eval on a lower model tier at low effort, sees it miss the quality floor (the minimum passing score, fixed before testing), and crosses that tier off.

The failure may belong to the prompt. Leftover prompt cruft can pull a cheaper tier below the floor. In one measured migration on an ordinary workload, the lower tier at low effort failed while the cruft survived, then passed when it was re-probed with a clean prompt, and it was the eventual cost winner. The developer should clean the prompt and rerun the same tier at low effort before discarding it. If the new score clears the floor by less than run-to-run noise, it needs a second run.